**The `sent_by` object in Bedrock thread events**

`sent_by` identifies who sent a `user.message` event in the example response of List Session Thread Events, the beta Claude Managed Agents endpoint on Amazon Bedrock. In that example the sender is an AWS IAM role, described by three fields: `type` set to `role_actor`, the role's `arn`, and a `role_id`.

```json
"sent_by": {
  "arn": "arn:aws:iam::111122223333:role/ExampleRole",
  "role_id": "AROAEXAMPLEID",
  "type": "role_actor"
}
```